Teams building a Claude sign-in into their app should plan for endpoints, parameters, and behavior that may change, and should know that the feature might not be fit for production use. The reason is its release status: Anthropic offers Sign in with Claude as prerelease software, classed as a Beta Service, and those changes can come during the beta.